`cancel()`, found on `client.messages.batches` in the Anthropic Python SDK, stops a Claude Message Batch, a collection of Messages API requests being processed asynchronously. Its argument is the batch's ID, such as `message_batch.id` from the object returned at creation. The call hands back a batch object, and the `processing_status` of that object shows `"canceling"`.

```python
cancelled = client.messages.batches.cancel(message_batch.id)
print(f"Status: {cancelled.processing_status}")  # "canceling"
```